An inventory bot's warehouse-lookup function sometimes throws an exception, yet Claude still finishes its answer. The developer checks only the top-level step of each run in her traces and can't find these exceptions there.

She uses the Messages tool runner in the Anthropic SDK, the loop that sends requests and runs tools, with OpenTelemetry tracing. The SDK's `anthropic.messages.tool_runner` span covers the loop and ends when the loop ends. If a tool's code raises an error, that tool's own span gets the status `ERROR` and the loop continues. She should search the child tool spans for `ERROR`; they have `error.type` set to `tool_error`.

A second case also needs care. If the application stops the runner, the status of the `anthropic.messages.tool_runner` span is unset, which means that the step stopped without completing or failing.